Render's official MCP server, which lets AI apps and agents manage Render cloud infrastructure through natural language, can both trigger deploys and inspect them. It does so within a workspace that the user chooses. The server's listing in the Claude marketplace includes three tools for deploys:

```
trigger_deploy
list_deploys
get_deploy
```